# How to pair a Slack workspace with Claude Tag

Pairing links a Slack workspace to a Claude organization. You send `@Claude connect` in Slack, Claude replies with a pairing code, and you paste that code into the console. These steps avoid the common failures.

1. **Pick the right sender.** The message has to come from a Slack workspace admin or an Enterprise Grid org admin. Anyone else receives "Only Slack workspace admins (or Enterprise Grid org admins) can link this workspace to a Claude organization…" and no code.

2. **Pick the right channel.** Use one that has no guests and belongs to a single workspace. If the reply talks about guests, or about the channel being shared across workspaces, move to such a channel and send the command there.

3. **Send the command.**

```
@Claude connect
```

4. **Update the app if asked.** A reply containing "…installation is out of date" can arrive in place of a code. A Slack admin approves the update or reinstalls the Claude app, then sends `@Claude connect` again.

5. **Paste the code promptly.** A pairing code works once and lasts 15 minutes. The console error "Claim code is invalid, expired, or already used" calls for a new one: repeat step 3 and paste the result right away.

6. **Read a rejection carefully.** "Already connected to a different organization" is a different error from an expired code. It says that this Slack workspace is already paired to another Claude organization, which is often a trial org.